To get a runner going quickly, Marcus base64-encoded its startup secret and put it on the command line.

Encoding doesn't make that acceptable. For Claude Code self-hosted runners behind the self-hosted Agent Proxy (public beta), the secret a runner starts with must never be in a command's arguments, encoded or not. Marcus writes it to a file and gives the runner the path with `--environment-secret-file`. A file path in the arguments is fine.

His on-demand runners have a timing detail. The orchestrator that starts them names a file in `CLAUDE_RUNNER_WORK_ORDER_FILE`, and it deletes that file when the `spawn-runner` hook exits. The hook must therefore copy the file before it finishes. For a fixed fleet, he stores the environment secret the way the Kubernetes recipe for runners shows.